On a Saturday, a hobbyist called Ruben copies his settings file from an old project folder into a fresh download of a Slack agent app. He asks himself whether the new copy will pick the file up under its existing name.

Ruben's file is `.env.local`, which the old version of the Slack × Claude Managed Agents app read when it lived in `anthropics/claude-cookbooks`. The app runs on Claude Managed Agents, Anthropic's hosted runtime for stateful, tool-using agents. The version in `anthropics/claude-quickstarts`, under `managed-agents/slack`, reads its configuration from `.env`, not from `.env.local`.

So Ruben's settings need to go in a file named `.env`. The filename is one of three changes in the move, along with the setup method and the Anthropic webhook route. The claude-cookbooks README says the app behaves the same.